**SIGTERM and SIGINT on a self-hosted SDK worker**

SIGTERM and SIGINT cancel a self-hosted Claude Managed Agents worker only when the developer connects them, because `EnvironmentWorker` installs no signal handlers. In TypeScript, abort the `signal`. In Go, cancel the context. In Python, cancel the task running `run()` or `handle_item()`:

```python
task = asyncio.create_task(EnvironmentWorker(client, workdir="/workspace").handle_item())
loop = asyncio.get_running_loop()
for signum in (signal.SIGINT, signal.SIGTERM):
    loop.add_signal_handler(signum, task.cancel)
```

To stop the worker, send SIGTERM and allow at least 30 s before any hard kill, so that memory changes are still uploaded.